**Hosts that Claude Desktop's built-in SSH client can't handle**

Some hosts work only when Claude Desktop connects through the OpenSSH client on the device. If the built-in client is used for such a host, a card explains why it failed. It might say `Claude can't check <host>'s key here`, or `<host> needs a jump host, which Claude can't use here`, or "Claude's built-in SSH can't connect through a jump host (ProxyJump)". These cards all belong to the error "Host needs the OpenSSH client".